Preparing one Canva design for Facebook, Instagram and LinkedIn can be done from Claude in a single step. A user might ask, "Resize design DABcd1234ef for all social media platforms". The listing for the Canva plugin in the Claude plugin marketplace says that all major social platforms are handled in parallel and that exact pixel specifications are used. This work belongs to the plugin's resize skill.